Coefficient SuperAgent, a data agent in the Claude marketplace that answers questions about a company's business data, displays its results in three forms: charts, dashboards and data tables. All three appear directly in Claude. Its listing adds that users can open their dashboards in the chat and that the filters on those dashboards work there.